A language-exam prep company keeps a small database table of its Claude capacity pools, each with an owner and a note such as "essay scoring". The developer needs a column that joins a row to the organization's numbers, to the caps on individual workspaces, and to a second organization used for staging.

The Rate Limits API has a field that fits: the `id` inside each entry's `group` object. It identifies the rate limit group (one set of limits, such as those shared by several model versions) and is an opaque string with the `rlg_` prefix:

```json
"group": { "type": "batch", "id": "rlg_01Wn3pBz6kCg9vHtQ7mLxD5a" }
```

A group has the same `id` in every organization and on every workspace override, and the value never changes. The developer stores `group.id` as the table's key. The entry's own top-level `id` can't serve here, since it differs for each organization.